On his company-issued workstation, Rafael tries to test a Claude Code plugin with `--allow-tools "Bash(npm test *)"`, and each run is refused with an error that begins:

```text
A shell tool (Bash or PowerShell) was granted but this machine cannot confine it (no sandbox backend on this platform, or it is not installed)
```

The wording points at missing software, but on a machine that an organization manages, a `sandbox` key in its managed settings can be what makes `claude plugin eval` refuse shell-granting runs. In that case the full message ends with `this machine's managed settings:` followed by the key.

Rafael has two ways forward. He can ask his administrator whether that setting can change for his machine, or he can drop the shell grant from that run.